A brand strategist at an agency owes a client a brief by Friday. Three finished studies hold the evidence, and the client insists that claims be backed by participants' real words.

The studies ran on Remesh, a platform for structured conversations with hundreds of real participants. Through the Remesh connector for Claude, he can explore results across four angles: topics, sentiment, poll statistics, and audience segments, meaning the groups into which participants are divided. The connector also lets him pull verbatim responses, the exact text that people wrote, along with findings from one study or many.

He first looks at the topics and sentiment in each study, checks the poll statistics by segment, and then asks for quotes and findings from all three to be drawn into a brief. Summaries, briefs, and reports made this way are grounded in what participants actually said.